**Two machines behind one conversation**

A developer gives `claude-sonnet-5-6` a custom REPL that runs on the developer's own server and, in the same Claude API request, also adds the code execution tool. Claude may occasionally define a variable in one and then look for it in the other, or send a command to the wrong one. The cause is that the REPL lives in the developer's environment while code execution lives in Anthropic's sandboxed container. This arrangement is called a multicomputer environment.